IAM policies on Claude Platform on AWS can grant or deny API access workspace by workspace, yet there is a place where those identity and access management checks don't always run: the Claude Console. Certain Console pages skip the IAM check, and a session there spans the entire organization. Teams that use a workspace for each customer should take that organization-wide reach into account when deciding who gets a Console session.